# Reading the logs: four token endpoint failures from one afternoon

These lines come from a back end that exchanges authorization codes at `https://auth.claude.com/v1/oauth/token`, the token endpoint of Claude Platform OAuth, which is in beta.

```text
14:02 exchange error=invalid_client
14:20 exchange error=invalid_grant
14:41 exchange error=unauthorized_client
15:07 exchange error=user_profile_already_linked
```

**14:02.** Either the client ID is unknown, or the client assertion (the JWT that your identity provider signs to authenticate the app) failed a check. The app's **Client authentication history** in the Claude Console names the failed check. It helps for PAR and token requests but keeps no record of the revocation endpoint.

**14:20.** The error name alone leaves several causes open:

- The code expired (codes last 5 minutes) or had been used.
- The person who approved has since signed out.
- The `redirect_uri` or the PKCE `code_verifier` doesn't match the code.
- The customer approved the same scopes again while their connection has a refresh token.

A mismatch spends the code, so correcting the value and resending that code won't work. A refresh can return `invalid_grant` too, which is why the log records the operation beside the error.

**14:41.** The app isn't set up for this request. The refusal uses up no code, and on a refresh it revokes no refresh token. Compare `invalid_scope` returned because `billing:attribution` was removed from the app: that one does consume the code at the exchange.

**15:07.** After the person approved and before the exchange ran, the user profile or the organization was linked another way. The same error can appear on the redirect, when the organization is already linked to the app through another profile, or the profile through another organization.